Cutting manual effort while leaving finance teams in control is the result claimed for one workflow capability on the Claude Marketplace. The method given is coordination of three things across complex financial operations, namely AI agents, people and processes. Headed "Orchestrate financial workflows," this claim comes from the marketplace listing for BlackLine Systems.